Going straight back to Claude with an error is premature when the Claude sign-in comes back as denied. In the beta flow where users sign up while adding your connector, the person first gets your login page, which lists your other login options and offers a cancel control. Meanwhile, your server retains Claude's saved authorization request. Should they cancel, redirect to Claude's `redirect_uri` with Claude's `state` and `error=access_denied`. This is the handling for `access_denied` from your sign-in request to `auth.claude.com`.